Seat type decides whether a person can use only some or all of the ways to reach Claude in Slack. Mentioning `@Claude` in a real channel has no seat-type condition. Messaging Claude privately does: the user must hold a seat that includes Claude Code or, if the organization is on the Enterprise plan, have Cowork access on a **Standard** seat or a usage-based **Chat** seat. This requirement applies to Claude Tag's one-to-one DMs.